**A helper that starts late because server policy shadows it**

Suppose Claude Code launches while server-managed settings (the policy it fetches centrally) are shadowing a helper entry in the organization's managed settings. The helper doesn't stay inactive for good: it begins running the moment a fetch shows those settings are gone. Without such shadowing, adding or changing the entry simply needs a fresh launch of Claude Code to count. The managed settings key that follows this timing is `policyHelper`.